# Worked example: changing one project tag with the Claude API's beta endpoints

Suppose a project carries three tags, each made of a key and a value. Call the keys A, B and C. An administrator wants to give A a new value, remove B, and leave C as it is. The Claude API's beta tag endpoints handle this with a read, a write and an optional second read.

**Step 1: look at the current tags.** The Get Project Tags endpoint retrieves a project's tags. The project's ID goes in place of `{claude_project_id}`:

```
GET /v1/organizations/apps/projects/{claude_project_id}/tags
```

**Step 2: send only the changes.** The Update Project Tags endpoint can both set and remove tags, and it is reached by sending `POST` to the same path:

```
POST /v1/organizations/apps/projects/{claude_project_id}/tags
```

The request sets A and removes B. It does not need to mention C at all, because Update Project Tags merges what it receives into the tags that the project already has, and values for keys that are not named are kept.

**Step 3: check the result.** Calling Get Project Tags again retrieves the project's tags after the merge:

| Key | Named in the update? | Outcome |
|---|---|---|
| A | Yes, set | Holds the new value |
| B | Yes, removed | No longer on the project |
| C | No | Keeps its earlier value |

Had the administrator simply left B out of the `POST` request, B would have been treated like C and kept its value. Both endpoints belong to the beta API.